A product manager for a real-estate research assistant asks the developer how many minutes a speed prompt will take off each report. The developer looks for a figure in minutes and finds only percentages.

Anthropic reports the savings from the elapsed-time technique (a time sentence plus a clock on each request) as ratios between configurations. The reason is that tools set part of an agent's time. The Claude Opus 5.5 runs used the evaluation harness's own search, fetch and sandbox tools, and a customer's tools will run at a different speed. Minutes for the real-estate product have to come from timing its own runs.

One caveat affects the DRACO research results. Tool use passed through an Anthropic-internal safety check that customer requests don't have, adding time per request. Agents without the changes made more requests there, so the DRACO time savings probably look slightly larger.